Ravi, a mobile developer, spots a plugin in Claude Code that he doesn't remember installing. Before switching it off, he wants to know how it arrived.

The plugin's id answers that. Every Claude Code plugin has an id shaped as `<name>@<origin>`, which appears in settings files and in the output of this command:

```
claude plugin list --json
```

The text after `@` shows where Claude Code found the plugin. A marketplace name means he installed it from a marketplace he added. `inline` marks a session-only plugin, such as one passed with `--plugin-dir`. `skills-dir` points to a plugin directory under `~/.claude/skills/` or the project's `.claude/skills/`. `synced` means he or his organization turned it on for his claude.ai account. `builtin` means it is built into Claude Code. Ravi runs the command and reads the suffix, which also determines how the plugin is turned off.